Neither an affiliation with Microsoft Corporation nor an endorsement from Microsoft stands behind the Claude extension that controls Microsoft Word on macOS. That disclaimer appears on the extension's page in the Claude plugin marketplace, alongside the description of how it uses AppleScript automation to let Claude create, edit, format and manage Word documents. The extension carrying this disclaimer is Word (By Anthropic).